**What changes in the tool runner under the resumption beta?**

*Experienced user of the Anthropic Python SDK here. How does `client.beta.messages.tool_runner()` treat paused turns once `resumption` is on?*

Ordinarily, a message whose `stop_reason` is `pause_turn` makes the tool runner send the turn back unchanged so the server can resume it. With `resumption` enabled, which is a beta feature, the runner sends the token of that `pause_turn`. If the paused turn has no token, the runner disables `resumption`.

A second rule affects which tools execute. With the `resumption-2026-10-08` beta, the runner does not run the tool calls that come before a `fallback` block. If you use that beta and see a call positioned ahead of a `fallback` block go unexecuted, the runner is behaving as designed.